`messages` is where thinking blocks, Claude's recorded reasoning, go back to the Claude API: the response's `content` is added there unchanged, as one assistant message. How binding this is depends on the next request. When it returns tool results, sending every thinking block of the turn in progress is required. When it is a later user turn, sending them is recommended; the API decides by model which blocks to keep or strip, and it bills just the ones kept.